**Old agents slow down, new ones won't save**

After an inference provider switch removes fast mode acceptance for a model on a self-hosted Claude Managed Agents server, the effect depends on when the agent was stored. An existing agent that requests fast mode carries on at standard speed, and nothing flags the change. An attempt to save an agent with `speed` equal to `"fast"` for that same model is rejected. The message on that failed save is `fast speed not supported for model`.